**Running Claude Code without routine permission prompts**

If you want Claude Code to keep working without pausing for everyday approvals, but still want something screening risky actions, you need a mode where an automated check stands in for the prompts. In that mode a classifier evaluates tool calls and stops any it considers destructive, impossible to undo, or directed beyond your own environment. The permission mode that works this way is called auto mode.